Later turns of a conversation have to return certain data to the API, including citations, search results, thinking signatures and any search left running when the model called one of the app's tools. A Swift app built on Claude for Foundation Models (beta, targeting the OS 27 betas) doesn't resend these by hand, since the package replays them, even when the `Transcript` has been persisted. The data is stored on the transcript entries in a value that apps should regard as opaque, under the reserved metadata key `claude.content`.